Duplicate records, incomplete entries and people not linked to their companies are the Zeeg CRM problems that one skill in Claude's Zeeg plugin addresses. Using the Zeeg MCP tools, it locates duplicate or incomplete people and companies, draws on booking and form context to fill in missing fields, and connects people with their companies. The skill is called `crm-hygiene`.